A freelance developer has been hired to automate a dental chain's phone system on Zoom Phone and needs to know which permission to request for each API call. The partner-built Zoom plugin for Claude, in the anthropics/knowledge-work-plugins repository, has a lookup file for this: `skills/oauth/references/granular-scopes.md`. It maps Zoom Phone API endpoints to granular OAuth scopes, the permission strings that go with each endpoint.

The scopes follow the pattern `phone:<action>:<resource>`, usually ending in `:admin` or `:master`. The action is one of `read`, `write`, `update` or `delete`. Updating an auto receptionist IVR, for example, is listed like this:

```
phone:update:auto_receptionist_ivr:admin
phone:update:auto_receptionist_ivr:master
```

Every endpoint in the Group Call Pickup, Groups, IVR, Inbound Blocked List and Line Keys groups has both an `:admin` and a `:master` variant, so she will find a pair of rows for each of those calls.